An admin who wants to begin managing Claude Desktop on a third-party cloud from the web should contact their Anthropic representative before anything else. Signing in comes afterward, at the address claude.ai/admin-settings. That order, request first and sign-in second, is what Anthropic's September 8, 2026 announcement gives for getting started with the beta Enterprise Admin Console.